A policy librarian finds that both the saved link to a state's manual and the saved link to its landing page are dead. She has nothing left to click.

The fraud-detection skill in Anthropic's `anthropics/healthcare` repository plans for this. Its REFERENCE-DATA.md says that when the `index` URL in a state's `state-policy/<st>.json` config is dead too, the next step is a web search:

```
<state> Medicaid provider manual
```

The search works because the agency's domain stays stable even when paths move. The listed examples are health.ny.gov, tmhp.com, ahca.myflorida.com, mmis.georgia.gov and hca.wa.gov. She looks for the result on the agency's domain and finds the Medicaid policy documents from there. `CRAWL.md` holds the full re-discovery procedure. After locating the new address, she updates the config in place with the new `docs[].url` and a bumped `lastVerified`.